A refusal on the Claude Messages API is billed as usual even when the follow-up request is discounted, and so are the retry's tokens that the refusing model never read from its cache. One line of the bill does change. The slice of the prompt that the first model served from its prompt cache is charged at the read price on the second model, instead of being charged as a new cache write. Sending a fallback credit token, under the `fallback-credit-2026-07-01` beta, produces that repricing.